A developer processes scanned forms overnight with an image-enlarging tool that Claude calls. She worries about rectangles that run past the edge of the page or have their corners reversed, since one uncaught exception would stop the run.

`handle_zoom()` in the Claude Cookbook's Python zoom tool recipe deals with both cases. First it clamps Claude's pixel coordinates to the bounds of the viewed image, the copy Claude saw, whose size is `view_size`. If no valid rectangle remains after clamping, it returns an error text block as the tool result rather than raising:

```python
view_w, view_h = view_size
x1, x2 = max(0, min(x1, view_w)), max(0, min(x2, view_w))
y1, y2 = max(0, min(y1, view_h)), max(0, min(y2, view_h))
if x1 >= x2 or y1 >= y2:
    return [
        {
            "type": "text",
            "text": "Error: invalid region (need x1 < x2 and y1 < y2, within the image)",
        }
    ]
```

A region that only overhangs an edge is trimmed and zoomed normally. A reversed or empty region produces the error message, which Claude receives in the conversation.